"Not tried" comes with one of eight reasons when it appears in the options table of a measured latency search, which weighs many changes to a Claude API workload on an eval:

1. doesn't apply here
2. not available
3. already in the baseline
4. not asked for
5. small expected gain
6. above your cost limit
7. out of budget
8. needs an eval

The sixth also shows the lever's price and, where the limit is the default and not one the user named, says that no extra cost was agreed.